Guessing has become the routine for a developer at a wedding-photography marketplace. Alert emails about risky agent sessions aren't working, so he changes one value, waits, and changes another without knowing which is wrong.

His self-hosted Claude Managed Agents server already reports the problem. Settings errors for mail and for `console.url` appear as messages in the server log, and the `check-mail` command also shows the mail ones. His deployment is on Kubernetes, so he reads the log this way:

```
kubectl -n cma-server logs -l anthropic.com/role=server --tail=-1 --prefix
```

He should search the log before restarting anything. The message text points to the fix: `the server answered 535`, for example, means correcting `mail.username` or the password. Once he has fixed a settings error, he restarts the server.